**Q: On a brand-new hold in the claude-for-legal litigation plugin, `last_refresh` should stay empty until the first refresh happens, correct?**

That is mistaken. When the litigation-legal plugin's legal-hold skill first issues a hold, it sets `last_refresh` to the same date as `issued_date`. The field left empty is `released`, which is `null`. The skill fills in the `legal_hold` block of the matter's row in `_log.yaml`, the plugin's matter log, like this:

```yaml
legal_hold:
  issued: true
  issued_date: [YYYY-MM-DD]
  scope: "[one-line summary]"
  custodians: [list]
  last_refresh: [YYYY-MM-DD]   # same as issued_date on first issuance
  next_refresh: [YYYY-MM-DD]   # default: issued_date + 6 months
  released: null
```

The `next_refresh` date defaults to six months after issuance, and `scope` holds a one-line summary.